A machine with no browser installed can still complete the interactive sign-in of the `ant` CLI for the Claude API. The exchange goes through copy and paste: the terminal shows an authorize URL, the authorization returns a code, and you paste the code where the CLI is waiting for it. This suits a developer who is working on a remote host. The option that turns it on is `--no-browser`, so the full command is `ant auth login --no-browser`.